**Q: Our Claude access runs through a Google Cloud project (Anthropic managed). Which role lets me file the Enterprise Frontier Safeguards application, and is it the same on the AWS side?**

On Claude Models on Google Cloud (Anthropic managed), you need `roles/claude.admin` on the Google Cloud project whose Claude organization is applying. That role lets you open the Claude Console from Google Cloud.

Claude Platform on AWS asks for something different: the Admin role in the Claude Console, which you pick while signing in from the AWS Console.

One requirement is shared. On either platform, the applicant must have the Organization Admin role in each Claude organization that the company has already linked in the Verification Portal, where applications for Enterprise Frontier Safeguards (in beta) are submitted.